**How to repair pass-through tests for sampling parameters on `anthropic` Python SDK 1.x**

A pass-through test checks that an argument given to a call ends up in the outgoing request. Test suites written for 0.x sometimes used `temperature` as that argument. On 1.x such a test stops with a `TypeError`, since `messages.create()`, `messages.stream()`, `messages.parse()`, their `beta.messages` versions and `beta.messages.tool_runner()` no longer take `temperature`, `top_p` or `top_k`.

1. **Remove the arguments from the code under test.** Deleting them is the normal 0.x to 1.x fix.
2. **Keep the test and change its subject.** The forwarding logic is still worth checking, so assert on a parameter that 1.x still has: `stop_sequences`, `metadata`, `service_tier` or `max_tokens`.
3. **Word the test name and comments accurately.** The parameters left the SDK's method signatures. They were not removed from API version `2023-06-01`, which SDK 1.x sends and where each model determines whether it accepts them. API version `2026-10-21` is stricter: there the Claude API rejects all three for every model.

In the sketch below, `last_request_json()` stands for whatever capture helper the project already has.

```python
# 0.x test
client.messages.create(
    model="claude-sonnet-4-6",
    max_tokens=256,
    temperature=0.2,
    messages=[{"role": "user", "content": "Hi"}],
)
assert last_request_json()["temperature"] == 0.2

# 1.x test
client.messages.create(
    model="claude-sonnet-4-6",
    max_tokens=256,
    stop_sequences=["END"],
    messages=[{"role": "user", "content": "Hi"}],
)
assert last_request_json()["stop_sequences"] == ["END"]
assert last_request_json()["max_tokens"] == 256
```

The rewritten test still fails if arguments stop reaching the request, and it uses no name that 1.x removed.